# Worked Example: Three MCP Proposals Under SEP-2484

SEP-2484 sets a conformance test requirement for Model Context Protocol (MCP) proposals, called SEPs. This example applies it to three cases.

**Case A: SEP-2484 itself.** Paul Carleton created "Require Conformance Tests for Standards Track SEPs to Reach Final Status" on 2026-03-27, and it now has Final status. Its type is Process, the category for governance, workflow and community structure. Process SEPs are exempt, so the proposal falls outside its own rule.

**Case B: a guide to best practices.** Suppose a proposal collects guidelines that carry no normative force. That describes an Informational SEP, the second exempt type, and no conformance scenario is needed.

**Case C: a new response header.** Suppose a Standards Track SEP in `Accepted` status requires servers to send a new HTTP header. A conformant peer can detect a header, so the proposal changes observable protocol behavior and is in scope. Reaching `Final` takes three things:

1. A conformance scenario, an executable test of the normative requirements, carries the SEP number as a tag and is merged into the conformance repository.
2. A traceability file, mapping requirements to checks or exclusions, comes with the scenario.
3. A run of the scenario against the SEP's reference implementation passes.

With only two of the three in place, the proposal cannot leave `Accepted` for `Final`.

The conformance suite that holds the scenario is not reserved for official SDKs. A community SDK or a custom deployment may run it just as an official SDK does and report a compliance percentage.

One caution applies to all three cases. SEP-2484 is preserved as a historical record of the design as accepted, so authoritative requirements come from the current MCP specification and its changelog.